**We cut a lot of corners to ship our MVP. Was that a mistake, and what does Anthropic's Founder's Playbook suggest we do about it now that we're launching?**

It wasn't necessarily a mistake. Anthropic's Founder's Playbook treats some technical debt, meaning shortcuts taken in a codebase built for speed and validation, as a reasonable trade for velocity at the MVP stage. At Launch, though, that debt "starts accruing interest," and fixing it costs more the longer you leave it. The playbook's remedy has three parts: a systematic architectural audit to find structural weaknesses, targeted refactoring aimed at the worst of them, and a meaningful expansion of test coverage so that the next round of feature work doesn't bring the same problems back.